The `ANTHROPIC_API_KEY` environment variable overrides Workload Identity Federation (WIF) without any warning. WIF lets a workload trade its identity provider's JWT for a short-lived Claude API token, but the Anthropic SDK's credential precedence puts the API key variable above the federation tiers, and the first credential found is used. During a move from API keys to WIF, confirm the variable is unset in every place the workload runs: the container environment, CI secrets, and shell profiles.